**Developer Onboarding Guide (ONBOARDING.md)**

The Developer Onboarding Guide, ONBOARDING.md in the archived anthropics/riv2025-long-horizon-coding-agent-demo repository, is a tour of the autonomous coding agent shown at AWS re:Invent 2025. Its closing note says that it was generated from the codebase as of `2026-02-25` on branch `main`. The same note sets a rule for discrepancies: "If you find something that doesn't match reality, the code is ground truth — update this doc."